Conformance testing in SEP-1730, the Model Context Protocol (MCP) SDK tiering proposal created on 2025-10-29, applies to all SDKs and works by protocol trace validation. A test suite executes a scenario against the SDK and collects its protocol messages. It submits that trace to a validator, receives a compliance report and returns a pass/fail result to the SDK. For the initial version of tiering, simplified conformance tests run against an example server for each SDK. Details are left to a separate Conformance Testing RFC, described as forthcoming in this Final, historical proposal.